No header is sent when there is no value to mirror. If an MCP client calls a tool with `"region": null`, or leaves `region` out of the arguments entirely, it is required to drop the matching header, such as `Mcp-Param-Region`, from the Streamable HTTP request. An empty string is a different case and produces a header with an empty value. The rule applies to parameters annotated with `x-mcp-header`, the schema marker that maps a tool parameter to a header, and it comes from SEP-2243, created on 2026-02-04.